**What was the most ambitious thing Cox Communications had under construction with Claude?**

An agentic system that can take a whole sales segment from the first signal to a closed order. Eric Pace, Cox Communications' Head of AI, called it the company's "most ambitious piece" in Anthropic's Q&A dated June 25, 2026, and said Cox was still building it at that time. It was being built on top of the multi-agent systems Cox already had in production for its business-to-business marketing and sales funnel, all of them backed by Claude through Amazon Bedrock. Those underlying systems handle lead validation and enrichment, campaign creation and brief execution, and seller enablement.